`find_standard_statement` is the Learning Commons Knowledge Graph tool that the `k12-lesson-plan-creation` skill, from Anthropic's k12-teacher-skills repository, uses to resolve a lesson's standard. For English Language Arts lessons the call sets `academicSubject="English Language Arts"`. A search by code has this shape:

```
find_standard_statement(code=<code>, academicSubject="English Language Arts")
```

ELA codes look like RL.4.3, RI.6.6, RF.1.2b, W.8.1 and L.5.4. The skill tells Claude to place the verbatim statement text, exactly as written, in Section 1 of the lesson plan.